**How do I make Claude Opus 5 call one particular function from Python?**

Pass `tool_choice` with type `tool` and the tool's name. Claude Opus 5 accepts this forced tool use in the Claude Messages API, and the Python SDK request looks like this:

```python
client = anthropic.Anthropic()

tools = [
    {
        "name": "get_weather",
        "description": "Get the current weather in a given location",
        "input_schema": {
            "type": "object",
            "properties": {"location": {"type": "string"}},
            "required": ["location"],
        },
    }
]

response = client.messages.create(
    model="claude-opus-5",
    max_tokens=1024,
    tools=tools,
    tool_choice={"type": "tool", "name": "get_weather"},
    messages=[{"role": "user", "content": "What's the weather like in San Francisco?"}],
)
```

The `name` inside `tool_choice` points at the tool defined in `tools`, so Claude Opus 5 calls `get_weather` even if it could have replied directly. Keep manual extended thinking (`thinking: {type: "enabled"}`) out of this request, because it causes an error with a forced call. Swapping in `claude-opus-5-6` also fails, with a 400 error.